To understand how their data is processed when Claude is used with an MCP server, meaning a server that gives Claude access to tools, users are asked to read Anthropic's data handling policies. Those policies appear on privacy.claude.com in one collection for consumer accounts and another for commercial accounts. This request, with a link for each account type, is part of the Claude marketplace listing for the Synapse.org plugin.